**curl command for updating an external key?**

*Calling api.anthropic.com directly with an API key. What's the request?*

This calls the Claude API's Update External Key endpoint, `POST /v1/organizations/external_keys/{external_key_id}`:

```bash
curl https://api.anthropic.com/v1/organizations/external_keys/$EXTERNAL_KEY_ID \
    -H 'Content-Type: application/json' \
    -H 'anthropic-version: 2026-10-21' \
    -H "Authorization: Bearer $ANTHROPIC_API_KEY" \
    -d '{}'
```

Set `EXTERNAL_KEY_ID` to the ID of the key and `ANTHROPIC_API_KEY` to your API key, which is sent as a bearer token. Replace the empty `{}` with the fields you want to change: `display_name`, `geo` or `provider_config`. Omitted fields are left unchanged. The last two cannot be changed once any workspace references the config, and a Google Cloud key's provider and `key_name` can never change.